**Is there a common thread behind the bugs that only show up when Small Business plugin skills are chained together?**

Yes. Anthropic's Small Business plugin has a guide, `small-business/shared/chain-seams.md` in the anthropics/knowledge-work-plugins repository, about defects that appear at the "seams", the joins between skills when a command runs end to end. It says they share one shape: a figure that is true in one skill's world gets carried into another skill's world and is read as true there as well. The guide calls this the same mistake as the one in `absent-is-not-zero.md`, "one level up". In that companion file, the error was a hole in the data being read as a fact about the business.